A developer at an accounting firm has assembled a set of files for an add-on that staff should use in Claude, and she wants it to belong to the firm and to be published from her build script. The Claude API's beta Create Plugin endpoint does this:

```
POST /v1/organizations/plugins
```

The call creates an organization-owned Plugin together with its first version, and she supplies that version by uploading its files. The Plugin and its initial version therefore come into being in the same request. Ownership rests with the organization, which distinguishes it from member-owned Plugins. For later releases she adds versions to the existing Plugin with `POST /v1/organizations/plugins/{plugin_id}/versions`, which also works by uploading files.